**How organization members get a plugin's connector**

In an organization, setting up the MCP connector that comes with a Claude plugin on claude.ai or in Cowork takes two steps by different people. The connector is first added once for the whole organization, and each member then connects using their own account. This order applies on Team and Enterprise plans, where the first step belongs to an Owner.